**The Claude Agent SDK workshop has both `build_options()` and `_build_options()`. Isn't that duplicated code someone forgot to refactor?**

The duplication in anthropics/agent-sdk-workshop is intentional: one pattern, implemented twice in Python for different purposes.

`build_options()` in `01-guided-demo/agent.py` is meant to be read. It has minimal abstraction, every toggle is inline, and comments are everywhere.

`_build_options()` in `02-breakouts/_shared/agent_base.py` is meant to be used. It accepts any config module, validates it, and translates categories into tool names.

Merging them would either clutter the teaching version with generality or clutter the breakout version with workshop-specific comments. For a teaching repo, the maintainers consider two implementations the right trade-off.